**I'm drafting my first ticket routing prompt for the Claude API and staring at a blank page. How should it open? Do I tell Claude what it's supposed to be?**

Yes, give Claude a clearly defined role. For ticket routing, cast it as a classification system that carefully analyzes the ticket's content to work out the customer's core intent and needs. An opening along these lines does that:

```
You will be acting as a customer support ticket classification system. Your task is to analyze customer support requests and output the appropriate classification intent for each request, along with a one-sentence summary of the request.
```

After the ticket text, add: "Please carefully analyze the above request to determine the customer's core intent and needs."